`GET /v1/sessions/{id}/events` returns a Claude Managed Agents session's history, and after a reconnect that history may contain calls addressed to the client. Each one needs a check before the client acts. A call that already has a result must not be started. Neither should a call that the client's own record shows it began earlier. All remaining calls should be answered. Sessions that use async tools have their own additional guidance for reconnecting.